**Q: Netlify Skills for Claude Code is a single skill, right?**

No, it is a plugin that contains several. According to its marketplace listing, the Netlify Skills plugin for Claude Code bundles 12 skill references. The listing describes them as "factual, up-to-date" and says that together they cover the full Netlify ecosystem, from serverless functions and edge functions to caching, configuration and AI Gateway.

You install one plugin and get all 12 references with it. Each skill is loaded on demand when it is relevant, so a request about forms or deployment brings in the reference for that subject.